An `invalid_grant` refresh error in Sign in with Claude, a beta service, calls for a new sign-in with offline access, meaning the user approves the app keeping its access. Apps that keep tokens on each device have one extra rule: let the user start that sign-in. The reason is that a new sign-in with offline access ends the user's earlier tokens, including the ones held on their other devices.